Someone editing a file that may contain sensitive data gets four reminders from one example rule in the hookify plugin: make sure credentials are not hardcoded, use environment variables for secrets, verify that the file is in .gitignore, and consider using a secrets manager. The reminders appear under the heading "Sensitive file detected". Hookify, found in the GitHub repository anthropics/claude-plugins-official, creates hooks from markdown rule files, and the example rule that carries this warning text is `warn-sensitive-files`.